**Two kinds of report, two budgets**

A wine importer's research agent runs on Claude Fable 5 and produces two things: rough daily scans of new producers, and polished briefs for buyers. Both use the default effort level, and the bill is too high.

Lowering effort on the same model gives two measured options. Anthropic's results for Claude Fable 5 on WideSearch, DeepWideSearch, BrowseComp and GDPval were:

| Effort | Cost compared with the default | Accuracy |
| --- | --- | --- |
| `medium` | About 70% to 87% of the default's cost | Matched the default |
| `low` | A third to a half off the cost per task | 1 to 3 points lower |

The buyer briefs suit `medium`, since accuracy matters there. The daily scans are candidates for `low` if a small loss is tolerable. Because public benchmark tasks might have appeared in training, the developer confirms both choices on real producer lists.